**I figured `query()` and a client session return different things, so I need two readers for their output. Right?**

One reader is enough. In the Python Claude Agent SDK, `query()` and `ClaudeSDKClient.receive_response()` both return an `AsyncIterator[Message]`, and in both cases the stream ends after a `ResultMessage`. A function that accepts the stream and loops over it with `async for msg in stream` handles either. The April 2026 Claude Cookbook vulnerability detection notebook does this with a helper whose signature is:

```python
async def collect(stream: AsyncIterator[Message]) -> str:
```

It was factored out because the notebook runs that loop four times: threat-model bootstrap, threat-model interview, find and triage.